Circleback intends to keep building for larger teams. In Anthropic's case study, co-founder Kevin Jacyna said, “We’re excited to continue building an insanely good experience for larger teams where content is categorized and surfaced to the right people, at the right time.” That goal is why Circleback values what it describes as Claude's nuanced understanding and reliable performance; the platform was using Claude Haiku 3.5 and Claude Sonnet 4 when the case study was written.